The README of the computer-use-best-practices quickstart, in anthropics/claude-quickstarts, opens with a caution that running its agent outside a virtual machine is "strongly discouraged". The agent has full control of the mouse, keyboard and screen. It has no safeguards against taking screenshots that contain sensitive information and uploading them to the API, against deleting or overwriting important data, or against opening and operating any application on the machine.